`issuer_url` set to `https://accounts.google.com` defines the one federation issuer that Workload Identity Federation needs for Google Cloud on Claude Platform:

```json
{
  "name": "gcp",
  "issuer_url": "https://accounts.google.com",
  "jwks": { "type": "discovery" }
}
```

It covers Cloud Run, GCE, Cloud Functions, App Engine and GKE with Workload Identity. The `jwks` type is `discovery` since Google publishes its OpenID Connect (OIDC) discovery document openly. To distinguish one Google Cloud workload from another, write separate federation rules against this issuer rather than registering more issuers.